A developer of a recipe chatbot never configured how deeply the model reasons. On Claude Fable 5.2, he notices thinking before nearly every reply, even for a question about oven temperature. His prompt says "answer directly without deliberating," a line that Claude Fable 5.1 usually follows.

The explanation is the effort parameter, which controls thinking depth. The default effort level for Claude Fable 5.2 is `high`, so his requests run at `high` when he sets nothing. At `high` and above, Claude Fable 5.2 thinks before almost every reply. In Anthropic's testing, a prompt line like his didn't stop Claude Fable 5.2 from thinking at `medium` and above.

Adaptive thinking is always on for this model. When easy requests take too long or cost too much, he should use a lower effort level for those turns instead of relying on the prompt line.